An eager intern at a greeting-card design service volunteers to trigger the new alert for unlisted editors by signing off on whichever security item tops the page. The lead engineer stops him to choose the target more carefully.

Testing Claude Platform's Security posture allowlist rule takes a person who can attest but is not on the list, and a control that has no attestation and whose result no one relies on. The choice matters because the test attestation can change that control's result until it is cleared. The person attests to the control, then clears the attestation. The rule under test:

```sql
type == "org_security_control_attestation_updated"
AND actor.type != "system_actor"
AND NOT (actor.type == "user_actor" AND actor.user_id IN allowed_user_ids)
```

Both activities can take a while to reach the Compliance API Activity Feed, so an immediate alert is not guaranteed.